**Worked example: preparing to tune prompts for a newer Claude model**

A team runs a support assistant on the Claude API and wants to move it to a newer Claude model, adjusting the prompts to suit. They choose the `/claude-api hillclimb` flow, which repeats a cycle of running a fixed eval, reading failures and changing the app.

Their starting asset is a homemade script that feeds a fixed list of prompts to the assistant from the command line and prints a score, so the basic requirement of a runnable eval is met. Before writing any new tooling, a developer searches the repository and finds a wrapper around that script. One trial run shows that it works and that each case is stored with its full transcript, `model`, `usage` token counts (input, output and cache) and grade dict. They adopt the wrapper.

Next they ask what the score represents. The team cares about whether a customer's problem gets resolved, and an eval for that exists, but it is too expensive to run every round. The cheap script instead checks whether the assistant cites the right help article. They record in the plan that this is a behavioral proxy, and they schedule one run of the winning version on the resolution eval at the end.

Because the script was not produced by `/claude-api build-eval`, they audit its cases, runner and grader. Finally, since this is a migration, they review the new model's breaking changes and behavioral shifts so that every prompt change they propose accounts for them.